**Launch checklist: adding another AKS service to existing Claude API federation (Python SDK)**

This checklist covers a new service using Entra Workload Identity on Azure Kubernetes Service, in a tenant already registered for Anthropic's Workload Identity Federation.

1. Give the new managed identity its own federation rule (the conditions under which its Entra token is accepted). Sharing a rule would prevent revoking one workload without affecting the other.
2. Match the identity through `claims.oid`, `subject_prefix`, or both. A `subject_prefix` with the full 36-character object ID matches one subject only because these Entra `sub` values are fixed-length canonical GUIDs. The field gives no such guarantee in general.
3. Add `claims.tid`. The issuer URL pins the tenant already, and this match protects against drift from later edits to the issuer record.
4. Run the exchange from inside a labeled pod. `<APP_ID>` is the audience app registration's client ID.

```python
import os
from pathlib import Path

import anthropic
import requests
from anthropic import WorkloadIdentityCredentials


def fetch_entra_token_via_federation() -> str:
    federated_token = Path(os.environ["AZURE_FEDERATED_TOKEN_FILE"]).read_text()
    response = requests.post(
        f"https://login.microsoftonline.com/{os.environ['AZURE_TENANT_ID']}/oauth2/v2.0/token",
        data={
            "client_id": os.environ["AZURE_CLIENT_ID"],
            "grant_type": "client_credentials",
            "scope": "api://<APP_ID>/.default",
            "client_assertion_type": "urn:ietf:params:oauth:client-assertion-type:jwt-bearer",
            "client_assertion": federated_token,
        },
        timeout=5,
    )
    response.raise_for_status()
    return response.json()["access_token"]


client = anthropic.Anthropic(
    credentials=WorkloadIdentityCredentials(
        identity_token_provider=fetch_entra_token_via_federation,
        federation_rule_id=os.environ["ANTHROPIC_FEDERATION_RULE_ID"],
        organization_id=os.environ["ANTHROPIC_ORGANIZATION_ID"],
        service_account_id=os.environ["ANTHROPIC_SERVICE_ACCOUNT_ID"],
        workspace_id=os.environ.get("ANTHROPIC_WORKSPACE_ID"),
    ),
)

message = client.messages.create(
    model="claude-opus-5-6",
    max_tokens=1024,
    messages=[{"role": "user", "content": "Hello from Azure"}],
)
print(next(block.text for block in message.content if block.type == "text"))
```

The Python SDK performs the exchange at `POST /v1/oauth/token`. When it succeeds, that endpoint answers `200` with an `access_token` that starts with `sk-ant-oat01-` and an `expires_in` expressed in seconds.